**Lucid connector for Claude**

The Lucid connector is an integration listed in the Claude marketplace under the tagline "Ideate, diagram, and align teams." With it, a user can have Claude generate foundational Lucidchart diagrams directly from the conversation they are having. The listing presents this diagram generation as a way to simplify a workflow, and it offers an "Add to Claude" link for setting up the integration.